A project's `tags` object is returned by Get project details in Anthropic's Compliance API, which is available to Claude Enterprise organizations. List projects doesn't return tags. The object maps each tag's key to its current value, such as `{"cost_code": "CC-4410"}`, and it is never `null`. It is `{}` in cases such as a deleted project or an organization that isn't eligible for tags. If the API can't read the tags, the request returns a 503 error.